No identifier accompanies a role permission that covers all connectors. Its resource in the Claude API is nothing more than a tag:

```json
{
  "type": "all_connectors"
}
```

A permission aimed at one connector does need an ID, so it appears with `connector_id` under type `"connector"`. One aimed at the organization holds that organization's UUID in `organization_id` under type `"organization"`. All three are variants of the `resource` field on an RBAC Role Permission, as delivered by List RBAC Role Permissions, a beta endpoint restricted to Claude Enterprise organizations.